**Platform team owns our Claude Tag Terraform, but channel owners want to keep tuning their own instructions. How do we split that?**

Exclude that one setting in the resource's `lifecycle` block:

```hcl
lifecycle {
  ignore_changes = [settings.instructions]
}
```

Without this, the next apply of the Anthropic Terraform provider reverts edits made in claude.ai or Slack to `enabled`, `instructions`, `model`, `environment_id` or `guest_policy`. A setting that you declare is restored, and one that you omit is cleared. With `ignore_changes`, outside edits to `instructions` survive while the other four are still reverted.

One exception matters: `ignore_changes` has no effect on the first apply, which still clears a setting that you leave out. Claude Tag's API is a beta for Claude Enterprise organizations only.